**Q: I assumed the CI job's IAM role would take care of model access the first time the Claude Security scan runs on Amazon Bedrock. Is that how it works?**

No, the job's role cannot do that. Before the Claude Security plugin's GitHub Action can use Bedrock, an AWS admin has to submit Anthropic's use case form and accept the offer for each model with this command:

```bash
aws bedrock create-foundation-model-agreement
```

The account must serve three models: Claude Fable 5.2, which runs the scan unless the `model` input names another, plus Claude Sonnet 5 and Claude Opus 4.8. Fable has an extra step that comes first: the admin sets the data retention mode named in AWS's model card.